`vault_ids` is the field on a Claude Managed Agents session create request that attaches vaults, the stores that hold credentials for MCP (Model Context Protocol) servers:

```json
{
  "agent": "agent_abc123",
  "environment_id": "env_abc123",
  "vault_ids": ["vlt_abc123"]
}
```

Every MCP credential inside a vault belongs to exactly one MCP server URL. Anthropic uses that URL to work out which credential goes with which of the agent's declared servers.